Structured outputs serve code that parses what Claude returns. On Claude Platform, the feature makes responses follow a schema chosen by the developer, which matters because a single missing field can break the next step of a program. It is a fit when careful prompting has been tried and the replies still show schema violations such as invalid JSON, missing fields or inconsistent types. In rare cases a response might still not match.